A startup founder is preparing a talk for his developers and wants a real example of a product that was prepared the moment a new AI model came out. He also wants to know whether that readiness was planned or just good fortune.

One example appears in the description of a Code with Claude fireside session with Vercel's Guillermo Rauch. It says: "When Opus 4.5 landed, v0 was ready on day one — not by luck, but by design." The claim has two parts. The first is timing: v0 was ready on the first day of Opus 4.5. The second is cause: the description credits design and rules out luck.

When citing it, the founder should attribute the statement to the session description. For the reasoning behind it, he can watch the recording, in which Rauch and Anthropic's Angela Jiang discuss how Vercel architects for model step-changes.